**Q: Aren't MCP tunnels on Claude Platform organization-wide? I'm an admin, so I assumed I could archive any of them from one list in the Claude Console.**

No, they're workspace-scoped. An MCP tunnel (a research preview feature that routes traffic to MCP servers in your private network) belongs to the workspace that was selected in the Console when someone created it. The admin role gives you permission to archive, but you still have to be in the right workspace first.

If the tunnel was created in your staging workspace, for example, open the MCP tunnels page, select staging in the workspace picker in the sidebar, then open the tunnel's row menu and select **Archive**. Archiving is permanent and immediately stops the tunnel from accepting connections.